**Error codes of Retrieve Message Batch results (Claude API)**

Retrieve Message Batch results, `GET /v1/messages/batches/{message_batch_id}/results`, is the Claude API endpoint that streams the results of a Message Batch as a `.jsonl` file. Three error codes are listed for this endpoint: `claude_code_key_creator_not_member`, `cmek_key_disabled` and `organization_on_hold`. Each of the three comes with HTTP status 400, and each is delivered as the value of `error.details.error_code` in the response body. The endpoint can also return the Claude API's general HTTP errors.